# Change Review: A Draft Rollout Plan for Claude Desktop on Windows

A desktop engineer submitted this plan for deploying the Claude Desktop `.msix` for Claude for Government.

```text
1. File the app with software intake as an MSI and list its silent switches.
2. Add a step for prerequisite runtimes.
3. Turn on Windows Developer Mode on all devices.
4. Have each user install the package under their own account.
5. Add an AppLocker path rule pinned to the current version.
```

**Line 1: change.** The package is MSIX, not MSI or EXE. If the intake process names those formats specifically, confirm that it accepts MSIX. There are no vendor-specific switches to list, and the package installs without prompts when a management system deploys it.

**Line 2: remove.** The `.msix` is self-contained and needs no separate runtimes or frameworks beforehand.

**Line 3: replace.** Developer Mode is not required. What Windows policy must allow is the installation of trusted app packages from outside the Microsoft Store. If the security baseline configures **Allow all trusted apps to install** (`ApplicationManagement/AllowAllTrustedApps`), set it to enabled.

**Line 4: replace.** Install machine-wide. Intune, Configuration Manager or another management system can provision the package for all users from the system account. The alternative is an elevated PowerShell session running `Add-AppxProvisionedPackage` or the equivalent DISM command.

**Line 5: rewrite.** With AppLocker or App Control for Business (formerly Windows Defender Application Control), allow Claude Desktop by publisher or by package family name instead of by path. Drop the version pin, because a rule that matches any version keeps working as the app updates.